Application code that receives Claude's tool calls may depend on each input conforming to a JSON Schema. Take a tool that adds two numbers for a question like "What is 15 + 27?": its developer may want the input Claude sends to comply with the tool's schema. Claude Platform can enforce that compliance on Claude's tool inputs, and the feature that does so is named strict tool use.